# Incident review: retiring a render tool broke open conversations

This is an illustrative review of a video service built on the Claude Messages API with `claude-opus-5-6`. Its `render_video` custom tool ran as an async tool: each call got a `tool_result` with `status: "running"` at once, and the outcome followed as a late result for the same call.

**What happened.** The team dropped `render_video` from `tools` so that Claude would stop calling it. Requests in conversations that had used the tool began to return 400 errors, even where the render had finished long before.

**Cause.** Once a tool has been answered asynchronously, every later request of that conversation has to include its definition. The end of the call doesn't lift the requirement.

**Fix.** The definition was restored. A custom tool is withdrawn with a `tool_removal` block while its definition stays in place. That block belongs to mid-conversation tool changes, a beta feature. Where a model lacks the feature, the application answers any further call with a `failed` result stating that the tool is no longer available.

**Two defects found during the review.**

- The history trimmer deleted the oldest messages without looking at them. A running call must stay in `messages` with all of its results. An ended call and its first result must stay while any later result of that call remains.
- The sender posted an extra `user` message when a render finished just after its running result was queued. The API merges consecutive `user` messages, so this doesn't separate the two results, which need a response from Claude between them. A result that becomes ready during an in-flight request now goes in the message after that request's response.